An admin who declines a Claude Enterprise member's pending request for a higher spend limit can do so without triggering the email Anthropic would otherwise send the member. The Spend Limits API (Claude Enterprise organizations only) handles the refusal at `POST /v1/organizations/spend_limit_increase_requests/{id}/deny`, given an Enterprise Admin API key with `write:spend_limits`. In Python, the beta `deny` method takes the request ID, and `suppress_notification=True` silences the email:

```python
client = anthropic.Anthropic()

denied = client.beta.organization.spend_limits.increase_requests.deny(
    "slir_01AbCdEfGhIjKlMnOpQrSt",
    suppress_notification=True,
)
print(denied.status)
```